The latest release of an internal Claude add-on is misbehaving, and Callum, who manages releases at a games studio, wants colleagues back on last week's copy. He assumes that next week's fix will take over automatically once uploaded.

Update Plugin in the Claude Platform Organization API performs the rollback. It changes which stored version of an organization-owned Plugin is served to members:

```
POST /v1/organizations/plugins/{plugin_id}
```

Callum's assumption is wrong, though, because this call pins the served version. Once a Plugin is pinned, later uploads through the API are stored but no longer change what is served. Pinning cannot currently be undone, either through the API or in claude.ai. If he rolls back, uploading the fix will store it without serving it, and Update Plugin is the operation that changes which stored version members get.